Three kinds of request each have their own skill in Paycor's plugin for Claude. Questions to be answered from Paycor data go to `ask-wise`. Sending data from an open workbook, which applies only in Claude for Excel, is handled by `send-excel-data-to-wise`. Putting a document into Paycor records belongs to `upload-to-wise`. Together these three skills make up what is included in the Paycor WISE Assistant plugin.